Subtitle files at a small film distributor arrive in mixed formats. The developer wants an assistant that can write converter scripts, run them and save the output. Nothing about the job involves going online.

One entry in Claude Managed Agents (beta) supplies those abilities. Adding `{"type": "agent_toolset_20260401"}` to an agent's `tools` enables the prebuilt tools, including bash, file operations and web search. An agent should have only the tools it needs, so the two web tools are switched off through `configs`, a list of per-tool settings. In the Python SDK, with `client = Anthropic()`:

```python
agent = client.beta.agents.create(
    name="Subtitle Converter",
    model="claude-opus-5-6",
    system="You write scripts that convert subtitle files.",
    tools=[
        {
            "type": "agent_toolset_20260401",
            "configs": [
                {"name": "web_search", "enabled": False},
                {"name": "web_fetch", "enabled": False},
            ],
        },
    ],
)
```

Each `configs` entry names one tool and sets `enabled` to `False`.